Tortious interference with prospective economic advantage is templated in the claim-chart skill of Anthropic's litigation-legal plugin on the basis of Restatement (Second) of Torts § 766B. The five baseline elements are an economic relationship with probability of future economic benefit; the defendant's knowledge of the relationship; intentional, wrongful (independently tortious or unlawful) acts designed to disrupt; actual disruption; and damages. According to the template's jurisdiction caveat, California and several other states require the interfering conduct to be "independently wrongful", meaning a separate wrongful act beyond the interference itself. Local pattern instructions or statutes control over the baseline.